The marketing workflows in Claude for Small Business, `/social-content-engine` and `/marketing-monday`, work with 16 connectors that link Claude to a business's tools. The list is Apollo, Canva, Clay, Gmail, HubSpot, Intuit Mailchimp, monday.com, Notion, PayPal, Shopify, Square, Stripe, TikTok, Trello, Zoho CRM, and Zoho Desk. Claude can also draft the posting calendar, captions, and design briefs, and it can build the weekly page of results from exported sales and pasted reviews.